Programs that drive Claude Code through the Agent SDK, or in non-interactive mode with `--output-format stream-json`, can detect when fast mode has run out of usage credits. Fast mode isn't turned off there, unlike in an interactive session. Instead, every turn that passes without credits emits the text "Fast mode disabled · Out of usage credits" one time on the message stream. Look for it in a `system` message whose subtype is `notification`.